A LICENSE file that reads MIT can sit above file headers that read GPL, and a README can claim Apache for a package that has no license file at all. The metadata held by a package manager may be out of date too. Because of such mismatches, Claude is told to read each package's real license text when classifying dependencies, and not to rely on metadata alone. The instruction is part of `oss-review`, a skill in the ip-legal plugin in Anthropic's claude-for-legal repository.